**Pointing Claude at the right files by title**

An account executive at a staffing agency, Dana, names every document after the client it concerns. She wants a proposal deck for Harbor Foods and would rather not open and attach each file.

With the Google Drive integration enabled in Claude, her prompt can do the gathering. She tells Claude which phrase to look for in document titles and mentions any other file that it should pull:

```
Search my Google Drive for documents with "Harbor Foods" in the title. There should be discovery call notes, their RFP, and a competitive analysis. Also pull our standard pricing sheet. Use them to build a proposal deck.
```

Claude searches the connected files and synthesizes the relevant information into a deck. RFP here means the client's request for proposal. Before sending, Dana compares the pricing slide with the sheet in Drive, because a figure can come from an older version.